**An afternoon session in Claude Code, told through its hook events**

Hook events are the points in Claude Code's lifecycle where user-defined handlers run. Here is how several of them line up in one working session.

A developer resumes yesterday's session, and `SessionStart` fires, as it does for both new and resumed sessions. Claude Code restores the session's model on its own. That change triggers `PostModelSwitch`, which follows model changes even when nobody asked for them. The project's CLAUDE.md enters context, so `InstructionsLoaded` fires.

She types a request. `UserPromptSubmit` fires before Claude processes it, and the same event would fire for a turn that Claude Code started by itself. Later, a `.claude/rules/*.md` file is lazily loaded, and `InstructionsLoaded` fires a second time.

Midway through, a configuration file changes, which triggers `ConfigChange`. She has also set up a `FileChanged` hook whose `matcher` lists filenames to watch, and it fires when one of those files changes on disk.

Next she asks for a different model. Because the switch was requested, `PreModelSwitch` fires first and has the chance to block it. A switch requested by a client would be handled the same way. Her handler lets it through, and `PostModelSwitch` follows.

The context is then compacted: `PreCompact` fires beforehand, and `PostCompact` fires once compaction is complete. When she finishes and the session terminates, `SessionEnd` fires.